**Making the Claude Code CLI exit instead of using cached policy**

During an API outage, Claude Code normally applies an unexpired cached copy of its server-managed settings (organization policy delivered remotely), with some exceptions. Two configurations make the CLI quit at startup even though that copy is present, leaving only the `claude auth` subcommands unaffected. One is signing in through a Claude apps gateway, a self-hosted service that delivers managed settings remotely. The other is setting `forceRemoteSettingsRefresh` to `true`:

```json
{ "forceRemoteSettingsRefresh": true }
```